Up to 1,024 characters are available for telling Claude what an Agent Skill does and in which situations it should be used. The text may not be left blank, and XML tags are not allowed in it. A statement of function alone is incomplete, since the occasions for use belong there as well:

```yaml
description: Extracts text from PDF files. Use when a user asks to read the contents of a PDF.
```

This text is the value of `description`, a required field in the YAML frontmatter of `SKILL.md`.